**Q: In a skill-creator benchmark, an expectation fails every time my skill is loaded but passes without it. That suggests the skill itself could be the problem, doesn't it?**

It does. The benchmark guidance for skill-creator's analyzer agent says that when an expectation always fails with the skill but passes without it, the "skill may be hurting". The wording is tentative, so the pattern is a sign of possible harm rather than proof. The guidance is firmer about the reverse case. An expectation that always passes with the skill but fails without it shows that the "skill clearly adds value here". The analyzer checks for both patterns while going through each expectation across all runs in the `with_skill` and `without_skill` configurations.